**Comparison: where five December 2026 Claude updates apply and how each is triggered**

Anthropic's changelog post "Also shipped this week: December 14–18," dated Dec 19, 2026, led with fullscreen keyboard selection and link opening in Claude Code, older messages in VS Code, and company sign-in through an LLM gateway. It also listed further items for developers and admins. Five of those are compared here.

| Update | Audience | Where it applies | Trigger |
|---|---|---|---|
| Note on a permission prompt | Developers | Claude Code's screen reader mode | Select an option, then press Tab |
| Stack review | Developers | Claude Code | `/code-review --stack` |
| Effort level | Developers | A Slack thread, with Claude Tag | Mention Claude with `!effort` and a level, such as `!effort xhigh` |
| Shared environments only | Admins | Claude Code on the web, Team and Enterprise plans | An Owner turns off personal cloud environments |
| Plugin move | Admins | Claude Code | The `pluginRedirects` managed setting |

The reach of each update differs. A note accompanies the answer to a permission prompt. An `!effort` level decides how hard Claude works in the thread where it is given. A stack review examines a branch plus the branches it is stacked on in one run and sorts findings by branch, and `--comment` delivers each finding to its own branch's pull request.

The two admin items affect other people. Turning off personal cloud environments leaves members starting new sessions only in environments shared with the organization. The `pluginRedirects` setting moves people to a vetted copy of a plugin in an organization-managed marketplace, preserving the enabled state and non-secret options.